**Why define MCP prompts at all**

Prompts in a Model Context Protocol (MCP) server are pre-written instruction templates, and they earn their place through quality. Users can already ask Claude for most tasks directly: typing "reformat the report.pdf in markdown" produces a decent result. A specialized MCP prompt that has been thoroughly tested, handles edge cases and follows best practices produces a much better one for the same job.